Detection in the anthropics/healthcare fraud-detection skill stays deterministic even though a language model helps load the data, because the model's part in loading is the mapping of a payer's claims. That work is done once for each payer and produces three things in order: a re-runnable ingest, a validation of it, and a `.duckdb` path for the detection sweep to read. The procedure that covers this onboarding is called LOAD-CLAIMS.